An organization spend limit notice on Claude Platform on AWS, sent when the monthly limit set by your admin stops requests, goes only to the organization's **Email recipients**. The tier cap notice, sent when the usage tier's monthly spend cap stops requests, has a wider audience: those same recipients plus the email address used at AWS Marketplace sign-up. Role-based recipients, such as all admins, aren't available on Claude Platform on AWS.